**Any downside to having my agent set `GOPRIVATE` or `GONOSUMDB` for every host that gives it a checksum error?**

Yes: you lose a check. In a Claude Managed Agents (beta) cloud sandbox with `limited` networking, these two Go settings are how you use modules from hosts that `sum.golang.org`, Go's checksum service, answers with a 404. Both stop Go from verifying the module against `sum.golang.org`. For that reason, use them only for hosts you trust.

Instead of letting the agent add whichever host fails, decide which hosts you trust and name them. For example, when the version is already cached by `proxy.golang.org`:

```bash
go env -w GONOSUMDB=go.example.com
```

A version already listed in `go.sum` needs no checksum lookup in the first place.